**I got used to `.addUserMessage()` in Java and figured all of Anthropic's SDKs had that helper. Do Rust, PHP and Ruby add a user turn the same way?**

Each Anthropic SDK has its own style for putting a user turn in a Claude Messages API request. `.addUserMessage("...")` is the Java form, called on the `MessageCreateParams` builder. Rust creates the turn as a value and gives it to the builder in an array:

```rust
let question = MessageParam::user("Summarize photosynthesis.");
let params = MessageCreateParams::builder()
    .model(Model::ClaudeOpus5_6)
    .max_tokens(1000)
    .messages([question])
    .build();
```

PHP and Ruby pass a list of entries, each with `role` set to `user` and a `content` string. The PHP argument looks like this:

```php
messages: [['role' => 'user', 'content' => 'Summarize photosynthesis.']],
```

Ruby writes the same entry as a hash:

```ruby
messages: [{ role: "user", content: "Summarize photosynthesis." }]
```